Claude Desktop downloads and installs new versions by itself when the organization's "Auto-updates" setting is on. In the Compliance API activity feed, that "on" state is represented by false or by null, and true stands for "off". The same reading applies to `previous_value` and `current_value`, so a move from true to false means updates were switched back on. The inversion follows from the name of the update type, `claude_desktop_auto_updates_disabled`.